The storage bill for Yusuf's metrics backend climbed after his company began tagging Claude Code telemetry with a label that is different for every build job. He wants to keep the label without paying for it on every datapoint.

The label comes from `OTEL_RESOURCE_ATTRIBUTES`, the variable that adds custom attributes to Claude Code's OpenTelemetry export. By default, those attributes go to several places: the OTLP resource block, metric datapoints and events. A high-cardinality value, meaning one with many distinct values, increases storage cost when it sits on datapoints.

One setting restricts where the attributes go:

```bash
export OTEL_METRICS_INCLUDE_RESOURCE_ATTRIBUTES=false
```

With it, Claude Code sends the custom attributes in the resource block only. Yusuf should check his dashboards first, since any that read those labels from datapoints or events will no longer find them there.